**Claude Code routines for scheduled repository review**

Claude Code routines are a managed alternative to building and scheduling your own reviewer with the Claude Agent SDK. Setup happens once: you configure a prompt, repositories and connectors, and Claude then runs the routine on managed infrastructure. They fit solo developers who want their own GitHub repositories reviewed on a schedule. As of August 26, 2026, the publication date of the Claude Cookbook scheduled repository reviewer recipe, routines were in research preview and ran on Claude subscription plans.